An engineer proposes caching for a Claude API agent, but the logs show that most seconds pass outside the model, in queues and network calls. Caching cannot shorten those, so the wait calls for another lever aimed at that part. Even where an idea like caching or a smaller model does apply, it may break something, and that risk should be stated. Working through both questions is checking an idea's fit to the code.